**Claude Enterprise Admin API: Claude Science usage**

The Claude Enterprise Admin API, available on Enterprise plans only, returns Claude Science usage alongside an organization's other products. Per-member metrics come from this endpoint:

```
GET /v1/organizations/analytics/users
```

In the response, the `science_metrics` object holds the Claude Science figures: `distinct_session_count`, `message_count`, `delegation_count`, `remote_compute_job_count`, and `skills_used_count`.